**The prompt caching factor for Claude Opus 5.5**

Anthropic's caching factor is a ratio. The numerator is the token cost with every input token charged at the input price and output tokens unchanged; the denominator is the cost as a Claude Platform customer is metered, with a task's first request priced as a cache write. Re-pricing the recorded token counts of Claude Opus 5.5 on a 478-problem SWE-bench Pro subset gave these factors by effort level:

| Effort | Factor |
| --- | --- |
| `low` | 2.4 |
| `medium` | 3.3 |
| `high` | 3.8 |
| `xhigh` (one run) | 5.4 |